**Q: Hi! I wrote up how a feature of the `anthropic` gem works and figured the README was the natural home for it, or at least for a link to it. Does that fit the repo's rules?**

It doesn't. The CLAUDE.md guide in anthropic-sdk-ruby keeps documentation out of `README.md`, and that includes links to individual docs pages and links to Markdown guides in the repository. The README has a narrow job: it covers installation, a first request and the requirements, and it links to the docs site once. Documentation for the Anthropic Ruby SDK goes on platform.claude.com/docs.